**Sifting a lot of mostly useless information**

Some tasks require going through a large volume of material of which little turns out to matter. Anthropic's example email agent might handle this by running several different queries against an email history in parallel and receiving only relevant excerpts in place of full threads. Each helper works in an isolated context window and passes just the pertinent findings to the orchestrator. Simultaneous work and context management are the two main benefits Anthropic cited on September 29, 2025 for subagents, which the Claude Agent SDK supports by default.